The lead of a small game studio wants one helper to study the save system without touching anything, while another edits unrelated menu code at the same moment. She also wonders whether either helper will remember the morning's long discussion.

Claude Code subagents fit this arrangement. A subagent is an isolated Claude instance with its own context window. According to Anthropic's guide, multiple subagents can run in parallel, and each can have different permissions: a research subagent might have read-only access, while an implementation subagent gets full editing capabilities. As for memory, each subagent starts fresh, without the history of the conversation or the skills that were invoked in it, so neither helper inherits the morning's discussion. To get both running together, the guide advises asking explicitly, with wording such as "these can run in parallel."